**`settings` in a default Get Slack Channel response**

The `settings` object returned by the Claude API's beta Get Slack Channel endpoint (`GET /v1/organizations/claude_tag/slack_channels/{id}`) holds, by default, only what the Claude Tag channel itself stores. The default applies when the `include_inherited` query parameter is `false` or is left out of the request. In this view, a setting that comes back null is not set on the channel, and the channel inherits it from a settings level above.